**Q: Complex prompt, many rules, Claude breaks some of them. Fix?**

Split the job into a two-step chain, meaning two requests sent one after the other.

1. **First request:** send Claude your original prompt with all of its constraints. Accept that the result will be imperfect and may violate some of them.
2. **Second request:** give Claude that result and ask for a revision, with specific, focused instructions about what to change.

For a technical article, the second request might tell Claude to remove any place where the author is identified as an AI, delete all emojis, and replace cringey writing with text a technical writer would produce. This replaces the effort of fighting every violation inside one massive prompt.